Tag values in Claude Enterprise are the codes assigned under a tag, such as `CC-1042` under `cost_code`. A value can be up to 256 characters long and may include spaces and commas. Values that rely on invisible characters, such as combined emoji or some Persian or Sinhala words, are rejected. All users in the organization can see tag names and values, so sensitive information should be kept out of them.